Firmware updates for a fleet of rental e-bikes take twenty minutes, and the developer wants the agent to hear "40 of 200 bikes done" along the way. The first idea was to answer the same tool call repeatedly, once per milestone.

Claude Managed Agents doesn't work that way. In a session with async tools (beta, header `managed-agents-2026-04-01`), a custom tool is one whose calls the developer's own code answers, and each call has only one result. A running custom tool therefore can't send progress.

Updates travel as messages instead. The backend sends a `user.message` event with the milestone text while the call stays open, and it saves the single `user.custom_tool_result` event for the end. The session's primary thread reads the message, even when a subagent made the firmware call, so the text should say which job it describes.